A prompt can forbid file saving, and a Claude Agent SDK agent running with `permission_mode="plan"` may write its plan to a file regardless. The plan text is still recoverable, because the tool call shows up in the message stream. Python code watches the blocks of each message for one whose `type` is `"tool_use"` and whose `name` is `"Write"`, then reads `block.input["content"]`. The Claude Cookbook's chief of staff notebook calls this technique Write tool capture.